Tomasz maintains a Rust service that summarizes warehouse reports, and for months it has called Claude through request code that he wrote by hand. He wants to stop maintaining that layer. Anthropic publishes its own Rust client library for the Claude API, the `anthropic` crate, and one command adds it to his project:

```sh
cargo add anthropic
```

Before switching, he should know the crate's status. The Rust SDK is a public beta, which means pre-release software, and breaking changes may arrive that require updates to his code. The library is licensed under Apache 2.0, while his use of the Claude API itself remains governed by his agreement with Anthropic. Suggestions, bug reports and feature requests go to the issue tracker at https://github.com/anthropics/anthropic-sdk-rust/issues/new.